At a mid-sized software company, sales records its calls in one tool, support uses another, and product keeps its own notes, so no department sees what the others heard. The chief operating officer asks whether other companies have moved everyone onto a single system. Anthropic's case study of Circleback, a meeting intelligence platform built on Claude, says companies were deploying it organization-wide. They used it to replace specialized tools that create information silos, where knowledge stays inside one team's software. According to the case study, this kind of adoption creates a shared source of truth that improves collaboration across departments.